Rolling Claude out to a marketing agency's shared channels falls to the office's one admin, who is torn between connecting everything at once and connecting almost nothing.

Anthropic offers both an observation and a method for Claude Tag. The observation is that the teams getting the most out of Claude grant it generous access from the start and pare access back depending on their organization's admin preferences. Anthropic says agent identity, the model in which Claude has its own admin-defined access, keeps that access from travelling somewhere it wasn't granted.

The advised method has three steps. The admin starts with a baseline profile in a few channels, reads the audit trail, and then extends access where the work justifies it, "one deliberate grant at a time." At the agency, that could mean beginning in two or three channels and reviewing the records before adding more.